Team leads rotate each quarter at a weather-alert service for sailors, and a scheduled job should give the incoming lead the admin role in the Claude Console organization. The job sends an access token from a federation rule with the `org:admin` scope, and the Admin API answers with a 400 and no error code.

A federation rule's token can't manage admins, which covers inviting an admin, giving a member the admin role, and changing or removing an admin. An automated job like this is a case for the exception for API keys. An admin turns on **Allow API keys to perform sensitive actions** on the Console's Security page, and the job can then send `POST /v1/organizations/users/{user_id}` with an API key.

With a personal key or service account key, the linked account must also be an admin. A leaked key has the same power for as long as the setting stays on.